In production, a shopping agent's MCP server takes the customer's identity from the authenticated request and never from a tool argument, according to the storefront-mcp-server README in `anthropics/commerce-agents`. That identity yields one `ShoppingSessionContext` per connection and serves as the key for executor, cart and memory. The reference implementation is simpler than this, since it acts for a single customer, the one given in the environment variable `STOREFRONT_MCP_USER_ID`.